# A conversation about what the person sees first

Two engineers are adding sign-up with Claude, which is in beta, to their connector's authorization server.

**Dana:** When someone clicks **Continue with Claude** in Claude's dialog box, the request reaches us with `idp_hint=claude`. Is that the first thing we test?

**Ilya:** The second. We check for an existing login first. A person who is logged in to our product can go straight to the permission screen, where they allow the client to access their account. We may also decide to treat them as logged out.

**Dana:** And a logged-out person with the parameter?

**Ilya:** Either we send our sign-in request immediately, which takes them to Claude's approval page, or we show an optional page with a single button that uses one of the allowed phrases. We act on the parameter once per saved request. Otherwise the person could get stuck in a redirect loop.

**Dana:** Why have that page at all?

**Ilya:** It lets people see our site before the approval page. Our product's name belongs on it, because some arrive from a plugin, a bundle of connectors and tools, that we didn't publish.

**Dana:** Without the parameter, they get our login page?

**Ilya:** Yes, with a Claude button next to the other options. That button starts the sign-in request, and any other login leads to the permission screen. People who signed up with Claude have no password with us, and some people never see the dialog box, so the page has to keep working.

**Dana:** If the parameter is there, can we drop the permission screen?

**Ilya:** No. Anyone can add `idp_hint=claude` to a URL. It proves nothing about the person or the client, so the screen always appears.